**Auction bids that lag behind the site**

Collectors ask a vintage-watch bidding assistant for the current top bid, and the figure it reports is sometimes older than what their browser shows. The likely cause is caching. Claude's web fetch tool caches results, so the content it returns may not be the latest version at a URL.

The `use_cache` parameter decides whether cached content may be returned. It defaults to `true`, and setting `"use_cache": false` makes the tool fetch fresh content. The parameter requires `web_fetch_20260309` or later, which includes `web_fetch_20260318`. Microsoft Foundry deployments hosted on Azure support only `web_fetch_20250910` and have no cache bypass.

Skipping the cache increases latency, so it is meant for rapidly changing sources or for users who explicitly ask for fresh content. Live bid pages qualify. The app's lookups of brand-history articles should keep the default.